**How can I switch off the inactivity cutoff for Claude streams in .NET, and what is it out of the box?**

The setting you want in the Anthropic C# SDK is `StreamIdleTimeout`. Left alone, it allows 5 minutes of silence: once a streaming response has started, the stream fails if no data arrives for that long. Assign `Timeout.InfiniteTimeSpan` to remove the limit altogether.

There are two places to put the option. Setting it on the `AnthropicClient` covers every stream from that client:

```csharp
using System.Threading;
using Anthropic;

AnthropicClient client = new() { StreamIdleTimeout = Timeout.InfiniteTimeSpan };
```

Setting it through `WithOptions` applies it temporarily and leaves the original client unchanged:

```csharp
var stream = client
    .WithOptions(options =>
        options with { StreamIdleTimeout = Timeout.InfiniteTimeSpan }
    )
    .Messages.CreateStreaming(parameters);
```

Here `parameters` is your `MessageCreateParams` instance.